A production planner opens the morning report that ran overnight with nobody watching and finds no floor map in it. She wonders whether the run failed.

It probably found no saved layout. In the Claude for Manufacturing plugin (anthropics/claude-plugins-official), the `daily-production-report` skill looks for its floor schematic's layout on every run. First `plant_setup.py find` brings in the plant setup page. Then the skill reads the `### Floor layout - <site>` section of the plant profile at `profile_path`. If no layout is there, it skips the schematic with a one-line statement and carries on with the rest of the report.

An unattended run never writes, so the overnight run could not have created a layout; that takes an attended setup turn with a floor plan. A layout that has no `Layout version` line is still usable: it is read as version 1.